**Claude Opus 5.6 under Legacy ZDR**

Claude Opus 5.6 is a Covered Model: it requires 30-day data retention unless an organization qualifies to use it with zero data retention. Holding a legacy zero data retention (Legacy ZDR) arrangement doesn't settle the matter, because not every such organization is eligible to use Claude Opus 5.6 under it. The eligibility rules have two exclusions. They don't apply to requests that use Enterprise Frontier Safeguards (EFS), and they don't apply to apps that use App Attest.